An intern at a recruiting firm assumes that the long-lived credential from a user's first Zoom approval can be stored once and used again and again. The partner-built Zoom plugin's token-lifecycle guide marks the opposite as critical: Zoom rotates refresh tokens on every refresh. A refresh token is the value an app trades for a new access token, and each trade returns a replacement while making the old one invalid. In the guide's example, the app sends `refresh_token=xyz789` and receives `"access_token": "def456"` and `"refresh_token": "uvw012"`. From that point `xyz789` no longer works and must not be reused; the next refresh has to send `uvw012`. The lifetime of the new refresh token varies, with about 90 days being common, and the guide treats that figure as changeable behavior.